To confirm that the eval harness works before paying for anything, the single-agent-loop-kit support-desk example offers a free check that asks for nothing beyond Python 3.10 or newer. No API key is needed and nothing has to be installed. The result is unscored, since the model answering is a stand-in driven by keyword rules. The check is the smoke run with the fake model, started from the example's folder:

```bash
cd single-agent-loop-kit/examples/support-desk
KIT_MODEL=fake python3 evals/run_eval.py --variant smoke
```